**Short names or full hostnames as route keys: are both legal?**

*I've seen configs for the MCP tunnel proxy written each way and can't tell which is correct.*

Both are valid, with one condition. In the MCP tunnel proxy (Claude Platform, research preview), `routes` is a flat `map[string]string`, not a list, and each key can be a full hostname or a bare subdomain. Bare subdomains require `tunnel_domain`, the base domain assigned to your tunnel, so that the proxy can strip that suffix from incoming hostnames:

```yaml
tunnel_domain: <tunnel-domain>
routes:
  wiki: http://10.0.0.12:8080
```

When `tunnel_domain` is empty, a short key such as `wiki` isn't usable, and every key must be the exact full hostname.